# How to page through session resources on the Claude API

This procedure fetches the resources of a Managed Agents session in batches with the beta List Session Resources endpoint, using curl.

**1. Start from the basic call.** It sends the version `2026-10-21`, the beta header `managed-agents-2026-04-01`, and your API key as a bearer token.

```bash
curl https://api.anthropic.com/v1/sessions/$SESSION_ID/resources \
    -H 'anthropic-version: 2026-10-21' \
    -H 'anthropic-beta: managed-agents-2026-04-01' \
    -H "Authorization: Bearer $ANTHROPIC_API_KEY"
```

With no `limit` in the query, this returns all of the session's resources.

**2. Choose a page size.** The optional `limit` query parameter is an int32 number that caps how many resources come back per page. Its maximum is 1000.

```bash
curl "https://api.anthropic.com/v1/sessions/$SESSION_ID/resources?limit=100" \
    -H 'anthropic-version: 2026-10-21' \
    -H 'anthropic-beta: managed-agents-2026-04-01' \
    -H "Authorization: Bearer $ANTHROPIC_API_KEY"
```

**3. Read both response fields.** `data` is the array of `BetaManagedAgentsSessionResource` objects, ordered by `created_at`. `next_page` is optional and is either a string or null.

**4. Send the cursor back.** When `next_page` holds a string, that string is an opaque cursor, meaning a marker that you return unchanged rather than interpret. Store it in a variable such as `NEXT_PAGE` and pass it as the optional `page` query parameter.

```bash
curl -G https://api.anthropic.com/v1/sessions/$SESSION_ID/resources \
    --data-urlencode "limit=100" \
    --data-urlencode "page=$NEXT_PAGE" \
    -H 'anthropic-version: 2026-10-21' \
    -H 'anthropic-beta: managed-agents-2026-04-01' \
    -H "Authorization: Bearer $ANTHROPIC_API_KEY"
```

**5. Stop at null.** Repeat step 4 with the cursor from each new response. A null `next_page` means that no more results remain.